**Q: Restart blocked, Remote Control on. How do I get onto the installed Claude Code version?**

Exit and relaunch by hand. Claude Code can't restart while its Remote Control feature is connected, and it tells you so with this message:

```
Can't restart while Remote Control is connected. To use the installed version, exit and start Claude Code again, then run /resume.
```

Follow the three steps in that order:

1. Exit Claude Code.
2. Start Claude Code again.
3. Run the `/resume` command.

This message is separate from `Can't restart while work is running in the background`, which blames background work and not a Remote Control connection.